# What to have ready before each credential task

Credential maintenance in self-hosted Claude Managed Agents on Kubernetes uses `kubectl`, `helm`, `openssl` and the admin CLI `cma-server-admin`. Each task has its own preconditions.

**Reading the chart-created environment key's expiry** takes one command: `kubectl -n cma describe secret cma-environment`.

**Renewing that key** calls for the installed release's archive, with your shell in its top directory, and an expiry within 60 days. Outside that window the upgrade stores no new key, and nothing else renews it.

```bash
helm upgrade cma-server kubernetes/server/chart --namespace cma-server -f cma-server-values.yaml --wait
kubectl -n cma rollout restart deployment/cma-dispatcher
```

**Renewing the dispatcher's certificate** sends you back to the install step "Create the sandboxes' namespace and certificate." Rerun that step's `openssl` command and the two `kubectl` commands after it, then restart the dispatcher with the `rollout restart` command above.

**Revoking a key that you created for your own workers** needs the most preparation:

- The server API key in `ANTHROPIC_API_KEY`.
- A server address for `-base-url`. Use `http://127.0.0.1:8400` while the port-forward is running, or any other address where you reach the server, in which case no port-forward is needed.
- The environment's ID for `-env`.
- The old key's ID, which `list-keys` finds when given the same `-base-url`, `-env` and `-key-file` flags.
- Certainty that no worker still uses the old key, since one that does gets a `401` error and gives up its session.

```bash
echo "$ANTHROPIC_API_KEY" | ./cma-server-admin revoke-key \
  -base-url http://127.0.0.1:8400 -env env_01595EKxaaTTGwwY3kyXdtbs \
  -key-id etok_01AbCdEfGhIjKlMnOpQrStUv -key-file -
```